**Decision guide: archive or delete in the Claude API beta**

The Claude API beta treats archiving and deleting as separate operations. An archive call is a `POST` to a path ending in `/archive`, and a delete call uses the `DELETE` method on the object's own path. Which calls are listed depends on the resource. Braces mark ID placeholders.

**If the object is a session,** both are available: `POST /v1/sessions/{session_id}/archive` and `DELETE /v1/sessions/{session_id}`. To find or inspect it beforehand, use `GET /v1/sessions` or `GET /v1/sessions/{session_id}`. If it only needs changing, `POST /v1/sessions/{session_id}` updates it, and `POST /v1/sessions` creates a new one.

**If it is a thread within a session,** the listed call is archive: `POST /v1/sessions/{session_id}/threads/{thread_id}/archive`. Threads can be listed with `GET /v1/sessions/{session_id}/threads` and read individually with `GET /v1/sessions/{session_id}/threads/{thread_id}`.

**For a deployment,** use `POST /v1/deployments/{deployment_id}/archive`; the beta reference shows no delete call among its deployment endpoints. `GET /v1/deployments` lists deployments, `GET /v1/deployments/{deployment_id}` fetches one, `POST` on that ID path updates it, and `POST /v1/deployments` creates one.

**With a memory store,** the choice matches that of a session: `POST /v1/memory_stores/{memory_store_id}/archive` or `DELETE /v1/memory_stores/{memory_store_id}`. The collection path `/v1/memory_stores` takes `GET` to list and `POST` to create, and the ID path takes `GET` to retrieve and `POST` to update.